When application code executes file operations on Claude's behalf, a requested path that leads outside the intended directory should never be served. For the Claude API's memory tool (Claude 4 and later models), the intended directory is `/memories`, and all memory operations should be confined to it for security, with the application's handler refusing other paths. This safeguard is called path traversal protection.